**Onboarding conversation: where do Claude Code settings go?**

**Dana:** I have a list of Claude Code changes for our repository. Does everything go in `.claude/settings.json`?

**Marco:** That depends on each key's scope. That file is `Project`. Your own `~/.claude/settings.json` is `User`, `.claude/settings.local.json` is `Local`, and whatever the organization deploys is `Managed`. A key marked `Any file` fits all four, while `Global config` keys live in `~/.claude.json`.

**Dana:** First item: register our plugin marketplace and switch on one plugin.

**Marco:** Use `extraKnownMarketplaces` to register the marketplace, which works for a repository or an organization. Then `enabledPlugins` turns individual plugins on or off per scope. Both are `Any file`, so the project file is fine.

**Dana:** Next, a script that should run at a certain point in Claude Code's lifecycle.

**Marco:** That's `hooks`, which runs your own commands at those points. If you add HTTP hooks, `httpHookAllowedEnvVars` restricts which environment variables they can place in headers. Both of those are `Any file` too.

**Dana:** We also agreed to turn off Remote Control.

**Marco:** `disableRemoteControl` does that, and any settings file can hold it.

**Dana:** Last one. I want issue IDs in the output to be clickable.

**Marco:** `footerLinksRegexes` makes issue or review IDs into links below the input box, but its scope is user or managed only. It can't go in the project file. Each of us adds it to `~/.claude/settings.json`, or the organization deploys it.